A finished run leaves a session behind, and retiring it automatically can seem tidy. In Claude Managed Agents that step cannot be taken back: an agent, environment, session, vault or credential becomes read-only permanently once archived. Retiring a production agent or environment also shuts out new sessions, while existing ones carry on. Unless the user has explicitly requested it, cleanup code should leave sessions and production agents, environments, vaults and memory stores alone and avoid calling `.archive()` on them.